Reviewing her team's Claude Code setup, an engineering manager named Leila finds four plugin catalogs added and wants to know which ones come from Anthropic.

These catalogs are plugin marketplaces, and the name of each one places it in one of three tiers:

- **Official**: it carries one of Anthropic's official marketplace names, which include `claude-plugins-official` and `claude-code-plugins`.
- **Community**: it carries one of Anthropic's community names, for example `claude-community`.
- **Third-party**: any marketplace with another name.

Claude Code accepts the official and community names for marketplaces sourced from `github.com/anthropics/` repositories. Leila's list shows `claude-plugins-official`, `claude-community`, and two names her team chose, so she has one official, one community, and two third-party marketplaces. The tier doesn't limit what a plugin can do: one from any tier can run code with the installing user's privileges.